Running operations for a research team, Devon has to decide where an event schedule will live. Some analysts want to sort it in a spreadsheet, others only read email, and one asks whether it can show up beside her meetings.

The catalyst-calendar skill, from the equity-research plugin in Anthropic's anthropics/financial-services repository, lists three outputs in its final step. The first is an Excel workbook with a calendar view and sortable columns, which suits the analysts who want to reorder events. The second is a weekly preview email or note written in markdown, a plain-text formatting style, for those who prefer a summary. The third, an integration with Google Calendar, is marked optional. Devon can plan around the workbook and the note as the standard deliverables and treat the Google Calendar link as an extra.